**One-step artifact update**

A one-step update is a small change that Claude makes to an artifact's file as part of a publish. An artifact is the live web page that Claude Code publishes from a session to claude.ai on Pro, Max, Ultra, Team, and Enterprise plans. What sets a one-step update apart is how the change is made: it travels with the publish itself, instead of going through an `Edit` or `Write` call.